Two paths cover the creation, reading, changing and removal of an organization's telemetry destinations. On the collection path, /v1/organizations/telemetry_destinations, POST creates a `TelemetryDestination` and GET lists them as `SyncPageCursor[TelemetryDestination]`. On the item path, /v1/organizations/telemetry_destinations/{destination_id}, GET reads and POST updates a `TelemetryDestination`, while DELETE removes it and answers with `DeletedTelemetryDestination`. Python code using the Anthropic SDK reaches these as `create`, `list`, `retrieve`, `update` and `delete` on `client.organization.telemetry_destinations`.

```python
client.organization.telemetry_destinations.create(**params) -> TelemetryDestination
client.organization.telemetry_destinations.list(**params) -> SyncPageCursor[TelemetryDestination]
client.organization.telemetry_destinations.retrieve(destination_id) -> TelemetryDestination
client.organization.telemetry_destinations.update(destination_id, **params) -> TelemetryDestination
client.organization.telemetry_destinations.delete(destination_id) -> DeletedTelemetryDestination
```